A property-management developer wants an agent to review a tenant's photo of a leak together with the lease. Both files sit on a web server, and his first idea is to pass the links.

Claude Managed Agents sessions on Amazon Bedrock (beta) need the content itself. In a `user.message` event, Amazon Bedrock takes neither an image nor a document by URL or by file ID. An `image` block carries base64 data directly. A `document` block carries base64 data or text, and a base64 document must be a PDF with `media_type` set to `application/pdf`. His code downloads both files, encodes them, and places the blocks in the message's `content` array. The lease looks like this:

```json
{
  "type": "document",
  "source": {
    "type": "base64",
    "media_type": "application/pdf",
    "data": "<base64-encoded PDF>"
  }
}
```